Seven models mark the difference between two ways of hosting the same Microsoft product, as far as Messages API classifier refusals (safety-check declines) go: Claude Opus 5.6 plus the 5, 5.1 and 5.2 versions of both Claude Fable and Claude Mythos. They are listed on Microsoft Foundry (hosted on Anthropic) only. Microsoft Foundry (hosted on Azure) is limited to the five models that the two hostings share, which are Claude Haiku 5.5, Claude Sonnet 5.5, Claude Sonnet 5.6, Claude Opus 5 and Claude Opus 5.5.